Every weekend, a code-modernization service rewrites customers' old modules with Claude Sonnet 5.5. Nobody waits on the results, the bill is growing, and the largest rewrites need around 180K tokens, so a script stitches them together from several calls.

The Message Batches API addresses both complaints. First, batch requests are billed at a 50% discount on input and output, against Claude Sonnet 5.5's base prices of $2 and $10 per million tokens. Second, the output ceiling can go up. The synchronous Messages API stops at 128K output tokens, while a batch request to Claude Sonnet 5.5 can produce up to 300K. That larger limit is in beta and applies only when the request carries this beta header:

```
output-300k-2026-03-24
```

With the header in place, a 180K-token rewrite fits under the limit of one response.